**`--load-open-loop`: timing and summary fields (MCP Inspector)**

`--load-open-loop` makes an MCP Inspector rate-driven load test hold on to a slot, a scheduled call start, that comes due while every worker is busy. The slot waits and begins as soon as a worker frees. Each call is timed from its scheduled start, so queueing behind a slow server appears in `latencyMs`. The cap on calls in flight remains `--load-concurrency`. Slots still waiting when the window closes are counted in `droppedSlots`, and the summary includes `"openLoop": true`.